**Q: If I leave my admin shell open all day, will the SDK keep `ANTHROPIC_AUTH_TOKEN` fresh for me?**

No. The `org:admin` token that you export from the `ant` CLI for a Claude Console organization is short-lived, and nothing renews the value held in that variable. You will notice when requests begin to return 401.

Start by running the export again, which gets a new token if the old one has expired:

```bash
export ANTHROPIC_AUTH_TOKEN=$(ant auth print-credentials \
  --profile admin --access-token)
```

Should the 401s continue, sign in again with the same `ant auth login` command you used originally, such as `ant auth login --profile admin --admin`, and then rerun the export once more.